**Source grounding with Claude**

Source grounding is the practice of asking Claude to cite where each claim in its response comes from. With those citations in hand, a user can quickly check which claims hold up and which require additional research. It supports verification against something external to the conversation, such as documents or official docs, which was the most commonly reported checking practice among the Claude Academy participants in Anthropic's report of 2026-09-10. The user still does the checking, and the citations make that work easier.